**Why would Claude describe a fix and then not apply it, even though it has file access?**

Look at how the request was worded. Claude's latest models, including Claude 4.6 and later, are trained for precise instruction following, so a request for suggestions will sometimes get only suggestions, even when you meant for edits to be made. This phrasing tends to produce advice:

```text
Can you suggest some changes to improve this function?
```

State the action outright when you want it performed:

```text
Change this function to improve its performance.
```

```text
Make these edits to the authentication flow.
```

These models benefit from explicit direction to use specific tools as well, so say so when you want a particular one used.